A platform engineer, Farah, wanted to change the way Claude Code presents its answers in one of her team's sessions. The change did not go through, and Claude Code printed this:

```
Output styles are saved to local settings (.claude/settings.local.json), which this session doesn't load
```

The feature she was changing is the output style, and the message explains where it is kept. Claude Code saves output styles to local settings, in the file `.claude/settings.local.json`. The session Farah was in does not load that file, and that mismatch is why the message appeared.

So the question for Farah is whether a given session reads local settings at all. Knowing the path also helps when she wonders where an output style went after saving it in Claude Code: `.claude/settings.local.json` is the file to look at.